A logging step that records thinking for every Claude call should keep working when a response has no token breakdown attached. A conditional expression handles that case in Python by reporting 0:

```python
response = client.messages.create(
    model="claude-opus-5-6",
    max_tokens=16000,
    output_config={"effort": "xhigh"},
    messages=[{"role": "user", "content": prompt}],
)
details = response.usage.output_tokens_details
thinking = details.thinking_tokens if details else 0
print(response.usage.output_tokens, thinking)
```

The breakdown is `response.usage.output_tokens_details` in the Claude Messages API, and its `thinking_tokens` field holds the thinking count. Output tokens sit one level higher, at `response.usage.output_tokens`.